A TypeScript developer at a logistics company describes shipment summaries with Zod and converts the definition using Zod's default settings. The Claude Agent SDK rejects his schema, although the fields look correct.

The cause is a version mismatch. Structured outputs, the SDK feature that returns validated JSON from an agent, checks schemas with JSON Schema draft-07 and rejects any schema that declares a newer version. Zod targets draft 2020-12 by default, so an unconfigured conversion produces a version the SDK won't take. He fixes it by naming the target during conversion:

```typescript
import { z } from "zod";

const Shipment = z.object({
  destination: z.string(),
  parcel_count: z.number()
});

const schema = z.toJSONSchema(Shipment, { target: "draft-7" });
```

The option value is spelled `"draft-7"`. He then passes the result to `query()` as `outputFormat: { type: "json_schema", schema }` inside `options`.